Model processing is the phase that begins once Anthropic receives a request through the Anthropic API. Claude, meaning the model named in the request (such as "claude-haiku-4-5"), works through four main stages. Tokenization breaks the input into small chunks called tokens. Embedding converts each token into a long list of numbers. Contextualization refines those numbers based on surrounding words. Generation calculates probabilities for the next word and selects one.